The `type` of each entry in `usage.iterations[]` tells a cost tracker which model's rates apply when a Messages API request uses the advisor tool, a beta Claude API feature (header `advisor-tool-2026-03-01`) that lets a faster executor model consult a more capable advisor model. Entries typed `"message"` are billed at the executor model's rates, and entries typed `"advisor_message"` at the advisor model's rates. The array is the right input for cost logic because the advisor runs as a separate sub-inference, and its tokens never enter the top-level `usage` totals.